Getting a single page of Claude Managed Agents (beta) results from a loop is expected in SDKs other than Python and TypeScript when the loop runs over the plain list result. In Go, for example, the result of `client.Beta.Sessions.List` holds one page, and a separate method is needed to continue across pages. With Python or TypeScript, the list result itself can be iterated across pages. In each Anthropic SDK, the feature that follows `next_page` for you is the auto-paginating iterator.